# Timeline of One Access Token in `ZoomWebSocketClient`

`ZoomWebSocketClient` is the example JavaScript class in the WebSocket connection reference of the partner-built Zoom plugin, which lives in Anthropic's knowledge-work-plugins GitHub repository. This timeline follows it through the life of one Server-to-Server OAuth access token.

**When `connect()` is called.** The client runs `getAccessToken()` before anything else. That method POSTs to `https://zoom.us/oauth/token` with `grant_type: 'account_credentials'` and `account_id` in a body of type `application/x-www-form-urlencoded`. Its `Basic` Authorization header carries `clientId:clientSecret` in base64.

**When the token arrives.** The client saves `access_token` and records the expiry as `Date.now()` plus `expires_in * 1000`. It then opens `wss://ws.zoom.us/ws?subscriptionId=...&access_token=...`.

**When the socket opens.** Three pieces of setup run in the `open` handler:

```javascript
this.ws.on('open', () => {
  console.log('WebSocket connected');
  this.reconnectAttempts = 0;
  this.startPing();
  this.scheduleTokenRefresh();
});
```

**Every 30 seconds afterward.** A ping keeps the connection alive. It is sent only if the socket is open at that moment.

```javascript
startPing() {
  this.pingInterval = setInterval(() => {
    if (this.ws?.readyState === WebSocket.OPEN) {
      this.ws.ping();
    }
  }, 30000);
}
```

**Five minutes before expiry.** A timer set 300000 ms ahead of the expiry time fires `refreshToken()`:

```javascript
scheduleTokenRefresh() {
  const refreshIn = this.tokenExpiry - Date.now() - 300000; // 5 min before expiry
  setTimeout(() => this.refreshToken(), refreshIn);
}

async refreshToken() {
  await this.getAccessToken();
  // Close and reconnect with new token
  this.ws?.close(1000);
  await this.connect();
}
```

The method fetches a fresh token, closes the current socket with code 1000 (normal closure) and calls `connect()`, which begins the sequence again. The reference says access tokens expire after 1 hour, which places the refresh about 55 minutes in.

**When the connection ends.** The `close` handler clears the ping interval through `stopPing()`. Calling `disconnect()` clears it as well.